**How an MCP client announces the extensions it supports**

For an extension to be used, a Model Context Protocol (MCP) client has to tell the server it supports it, and the server must declare support too. The client makes its declaration in request metadata: every request's `_meta` carries a capabilities object, and inside that object an `extensions` field holds the declaration. The nesting, from outer to inner, is:

```text
_meta
  io.modelcontextprotocol/clientCapabilities
    extensions
```

The capabilities object is named `io.modelcontextprotocol/clientCapabilities`.